A restaurant booking assistant mostly answers questions about opening hours and table sizes. Replies feel slow and cost more than such simple questions should, so the developer wants Claude to stop reasoning altogether and just answer.

A full shutoff is often unavailable. Thinking, the work Claude does before answering, can be turned off on only a few Claude models. In the Messages API, models that accept the value turn it off with:

```python
thinking={"type": "disabled"}
```

In Managed Agents, thinking is always on.

The better first move is to lower effort, the setting that changes how readily and how deeply Claude thinks. Lower effort is the intended fix when routine requests take too long or cost too much, which is the booking assistant's complaint. Disabling thinking comes after that, and only if the chosen model allows it.